dot. is a plugin that appears in the Claude marketplace on claude.com under the listing name "leaveadot". Its tagline there reads "Get feedback on anything you build in Claude." The plugin is aimed at the step that comes after building: once a person has made something in Claude, dot. is meant to collect other people's reactions to it, which the listing describes as getting feedback "in seconds". It is added through the listing's "Add to Claude" button.